The token bill for a used-camera buying guide keeps climbing. Claude searches the web and fetches review pages, and most of the returned text has nothing to do with the lens in question. The developer considered having code trim the results but worried about paying for a sandbox as well.

Two Claude API changes from February 17, 2026 address this. The web search and web fetch tools gained dynamic filtering, which uses code execution to filter results before they reach the context window. The stated benefits were better performance and reduced token cost.

On the same date, API code execution became free when used with web search or web fetch, which removes the sandbox worry for this guide. The free condition is tied to those two tools: standalone code execution has its own pricing.